**First week on this codebase. Could someone show a minimal Python call that sends one end customer's message to Claude on Amazon Bedrock with Enterprise Frontier Safeguards applied?**

With the latest Anthropic Python SDK and its Bedrock package installed, it looks like this:

```python
from anthropic import AnthropicBedrock

client = AnthropicBedrock(aws_region="us-east-1")

message = client.messages.create(
    model="us.anthropic.claude-fable-5-2",
    max_tokens=128,
    messages=[{"role": "user", "content": "Hello"}],
    user_profile_id="uprof_011CZkZCu8hGbp5mYRQgUmz9",
    extra_headers={"X-Amzn-Bedrock-ProjectIdentifier": "proj_abc123def456"},
)

print(message.content)
```

Two arguments matter for Enterprise Frontier Safeguards (EFS). `user_profile_id` is the profile that identifies the end customer to Anthropic, and the extra header names the Bedrock project linked to that profile. Swap in your customer's own IDs, and set `aws_region` to the Region where their project lives. A missing or mismatched profile returns a 400 error, while a missing project can drop EFS silently.